Running Ubuntu on his laptop, a graduate student wants to watch a model click and type on a desktop so he can learn how such agents work. He wonders whether the computer-use-best-practices quickstart in Anthropic's anthropics/claude-quickstarts repository will run on his machine.

It targets macOS only. The project is a focused, pedagogical demo of Claude computer use that runs locally, with no Docker. Three of its parts are Mac-specific: the key handling, the `pyautogui` backend and `sandbox-exec`. The README states that a containerized or Linux variant is out of scope for this project. To use it, the student needs macOS, and the README advises a disposable macOS virtual machine, since the agent takes full control of the mouse, keyboard and screen.